Artifact-creation figures from the Claude API's beta Get Artifact Activity endpoint are requested one UTC day at a time, and 2026-01-01 is the earliest day that can be asked for. A script that backfills history therefore starts on or after that day and formats each value as YYYY-MM-DD. Every call to `GET /v1/organizations/analytics/artifacts` must carry that value in the mandatory `date` query parameter.

```text
GET /v1/organizations/analytics/artifacts?date=2026-01-01
```